**Q: What was the thinking behind how MCP extensions were designed? The proposal seems light on technical detail.**

The lightness is deliberate. SEP-2133 (Extensions), a Final Standards Track proposal for the Model Context Protocol created 2025-01-21, rests on three principles. The first is to start simple, with a relatively simple mechanism that lets people build and propose extensions (optional additions beyond the core protocol) in a structured way. The second is clear governance: for now, governance gets the attention and implementation details get less. The third is to refine later, adjusting the approach once there is more experience with extensions.

The SEP is a historical record of the design as accepted, so authoritative requirements come from the current MCP specification and its changelog.